Halfway through a wedding, plans change, and so does the event-coordination assistant that a catering company built on the Claude API. When the kitchen closes, the code regenerates the system prompt and drops the menu tools from the request. The next call sometimes fails with a 400 error.

The assistant runs on a Claude model with preserved thinking. On such models, rebuilding the system prompt or tools invalidates every later thinking block, meaning the thinking content returned within Claude's assistant turns. Editing earlier messages does the same, and so does summarizing earlier turns in place. A request after any of these three changes can get a 400 error.

The fix is to leave the existing history alone. New instructions go in as mid-conversation system messages, and server-side context management takes the place of hand-written summaries.